**The Atlassian MCP Plugin for Claude Code**

Atlassian MCP is a plugin in the Claude marketplace. Its job is to connect Claude Code to Atlassian Cloud products, and its listing names three of them: Jira, Confluence and Compass. Once the plugin is in place, a developer can integrate a development workflow with Atlassian's collaboration tools by writing requests in ordinary language.

*Scope of work.* The marketplace listing describes a broad set of tasks, all carried out through natural language commands. A user can search the organization's knowledge base, access documentation, create and manage issues, manage sprints, generate status reports and automate common workflows.

*Reading and writing.* Two of the key capabilities run in opposite directions. On the reading side, the plugin searches and summarizes content across Jira, Compass and Confluence. On the writing side, it creates issues and pages from a natural language request. A single plugin therefore covers both finding what a team has already recorded and adding new material to it.

*Access.* Authentication for the integration is handled with OAuth 2.1. According to the listing, the plugin respects the Jira and Confluence permissions that the user already has.

*Review points.*
- Product connected: Claude Code, linked to Atlassian Cloud.
- Atlassian products named: Jira, Confluence, Compass.
- Interface: natural language commands.
- Authentication: OAuth 2.1, with existing Jira and Confluence permissions respected.